Safe design choices, the ones that work universally and offend no one, dominate web training data. Because a model predicts tokens from statistical patterns in that data, those choices form a high-probability center, and Anthropic wrote on November 12, 2025 that Claude samples from it when given no direction. The result is a generic-looking frontend. Anthropic's article "Improving frontend design through Skills" calls this effect distributional convergence.